**Q: Just bought Max. Claude Code is still signed in to my pay-as-you-go Console account. How do I point it at the subscription?**

Run this command from inside Claude Code to switch to your subscription plan:

```
/login
```

It moves a session that is logged in through Claude Console pay-as-you-go (PAYG) over to your Pro, Max, or Ultra subscription. For someone starting fresh, connecting takes three steps. Confirm that the Pro, Max, or Ultra subscription is active, install Claude Code, and log in when Claude Code prompts you during setup or first use. Enter the same credentials that you use for Claude, because that login is what ties the subscription to Claude Code.